**An overdue notice that reads like a letter**

A public library's developer, Priya, has Claude draft overdue-book notices through Claude Platform. Her prompt gives a title and a due date but never mentions the channel, the sender or the reader, and the drafts don't suit the texts her system sends.

The missing piece is the context part of the prompt. Context tells Claude what the reply is for, where it goes, and who reads it. It answers the questions a newcomer would ask: "Is this a text or an email? Who is it from? Does anyone check it before it goes out?"

Priya writes the answers as plain facts:

```
This notice is a text message from Elm Street Library to a borrower
whose book is overdue. The app sends it automatically, and nobody
checks it before it goes out.
```